**How `autoMode` entries combine across scopes**

`autoMode` entries, which configure the classifier in Claude Code's auto mode, are combined from every scope the classifier reads. A developer can add personal entries to `environment`, `allow`, `soft_deny`, and `hard_deny`, but cannot remove entries supplied by managed settings. Inside the classifier, allow rules act as exceptions to soft block rules, so an `allow` entry added by a developer can override an organization's `soft_deny` entry. The result is additive and is not a hard policy boundary.